# How to run a solo-frontier control agent in Claude Managed Agents (Python)

Measuring whether an orchestrator-and-workers team saves money requires a control: one frontier agent doing the same job alone. The Claude Cookbook notebook "Orchestrator pattern: big models for planning, small models for execution" (published July 2, 2026) builds it with the Python SDK's beta Managed Agents calls. Below, `BETAS` is the beta list passed to those calls, `env` is the environment the team's session already used, and `QUESTION` is the shared research question.

**1. Create the agent.** Use the orchestrator's frontier model and the workers' two web tools. `default_config` switches off the whole toolset, and `configs` re-enables two tools.

```python
solo = client.beta.agents.create(
    name="solo-researcher",
    model=ORCHESTRATOR_MODEL,
    tools=[{
        "type": "agent_toolset_20260401",
        "default_config": {"enabled": False},
        "configs": [
            {"name": "web_search", "enabled": True},
            {"name": "web_fetch", "enabled": True},
        ],
    }],
    system=SOLO_PROMPT,
    betas=BETAS,
)
```

**2. Write `SOLO_PROMPT` to match the team's rigor.** Require at least two independent fetches per fact (the authoritative page and one corroborating source), a re-fetch on disagreement, and nothing from memory or a single source. The answer must give both URLs for each fact, flag conflicts explicitly, and end with a self-audit that every claim has two citations.

**3. Open a session in the same environment and send the question.**

```python
solo_session = client.beta.sessions.create(agent=solo.id, environment_id=env.id, betas=BETAS)
client.beta.sessions.events.send(
    solo_session.id,
    betas=BETAS,
    events=[{"type": "user.message", "content": [{"type": "text", "text": QUESTION}]}],
)
```

**4. Stream quietly.** Overwrite the stored answer with each non-empty `agent.message`, and stop at `session.status_idle`.

```python
def text_of(content):
    return "".join(b.text for b in content or [] if b.type == "text")

solo_answer = ""
with client.beta.sessions.events.stream(solo_session.id, betas=BETAS) as stream:
    for ev in stream:
        match ev.type:
            case "agent.message":
                if text := text_of(ev.content).strip():
                    solo_answer = text
            case "session.status_idle":
                break
```